**Do declined requests eat into my rate limits? And what about the cache cost of retrying elsewhere?**

Yes to the first. A Claude Fable 5.2 refusal that arrives before any output counts against your rate limits whether or not it's billed. Billing is a separate matter: it depends on the refusal category, so don't assume that every such refusal is charged or that every one is free. For the second question, there is fallback credit. When you retry a refused request on another model, fallback credit refunds the prompt-cache cost of switching models.